**Context window use that input tokens don't show**

On the Claude Messages API, a small amount of the context window can be taken up by text that never appears in the input token count. With async tools, where slow calls are answered right away and finished later, this text is a short paragraph that the API may add to the system prompt. The condition for it is that the request's `tools` list includes the wait tool. It differs from the text that the API adds to running and late tool results, which does count toward input tokens.